Habit led a developer at a public library consortium to stub out a `PUT` call for editing a website rule and a `POST` call for creating one. The rules control which catalog vendors' sites Claude can reach. In the Claude Tag API, a beta open only to Claude Enterprise organizations, these rules are a Bundle's domain entries, and both jobs use `POST`. The path tells them apart:

```text
POST /domains               adds an entry
POST /domains/{domain_id}   updates an entry
```

Both paths follow `https://api.anthropic.com/v1/organizations/claude_tag/bundles/{bundle_id}`. The developer changes the edit stub to `POST` and puts the existing entry's ID in the URL. A `POST` without an ID is the add request, so the client should check that the ID is present before sending an edit. Each of the two requests returns the entry, which lets the consortium's tool display the saved result from the response itself.